**Q: I assumed an MCP server would throw an error if I attach task metadata and it doesn't do tasks. Right?**

No. In SEP-1686 (Tasks), the Model Context Protocol proposal created 2025-10-20, a task is a durable state machine that wraps a request, and you ask for one by adding the `modelcontextprotocol.io/task` key to the request's `_meta`. A receiver (the party handling the request) that does not support task augmentation on that request MUST process it normally and ignore any task metadata in `_meta`, so you simply wait for the ordinary response. A receiver that does support augmentation MAY still choose which request types get it, so support is not all-or-nothing. SEP-1686 is kept as a historical record of the experimental tasks feature in the `2025-11-25` specification; later protocol changes are not reflected in it.